`test-results.json` is the file in which the Default-FAIL contract of anthropics/cwc-long-running-agents records features. The developer creates it in the project, and every feature is one row. Each row starts out failing:

```json
{ "feature-1": { "passes": false }, "feature-2": { "passes": false } }
```

Under the contract, the agent can't mark a row as passing without opening evidence first.